A job that loops over every listed Claude Tag Bundle and updates its instructions can hit one Bundle that it can read but can't edit: the one claude.ai attached as part of an on-call setup. Changes to that Bundle's repositories, plugins, credentials, or domain entries fail the same way. The Claude Tag API, which is in beta and available to Claude Enterprise organizations only, responds with status `400` and the code `bundle_on_call`.